A restaurant ordering kiosk has grown a thick layer of repair code around its add-to-order function, patching quantities that arrive as words and sizes that aren't on the menu. The Claude API offers strict tool use for this problem. Setting `"strict": true` in a tool definition makes each completed call match that tool's `input_schema`, the JSON Schema object describing its parameters. The flag sits next to `name` and `description`, inside the definition that goes in the request's `tools` parameter:

```json
{
  "name": "add_to_order",
  "description": "Adds a menu item to the current order. Use it once the customer has chosen an item, size and quantity.",
  "strict": true,
  "input_schema": {
    "type": "object",
    "properties": {
      "item": { "type": "string", "description": "The menu item name." },
      "size": { "type": "string", "enum": ["small", "large"] },
      "quantity": { "type": "integer" }
    },
    "required": ["item", "size", "quantity"],
    "additionalProperties": false
  }
}
```

Strict tool use concerns the shape of completed calls. Whether a call happens is controlled by `tool_choice`, so under `auto` the kiosk still checks for a `tool_use` block.